Claude may tell the user that tests are underway and simply finish its turn, with `stop_reason` set to `end_turn` and no tool call. On another occasion it may call the `wait` tool. Either behavior is a way of waiting for a slow tool result under async tools on the Claude Messages API, so agent code has to cope with each and keep going while work is outstanding. Anthropic's example Python loop does that, and its basis is the program in the docs tutorial "Build an async tool loop".